**Why a tool may be unreachable from code execution**

A tool that the model can call directly but that Claude's code cannot reach from the code execution environment is behaving according to the Claude API default. Tools start out as model-only, and they stay that way until their definition says otherwise. This matters when adopting Programmatic Tool Calling (PTC) through the beta messages API, because existing tool definitions are not callable from code as they stand. The missing piece is the `allowed_callers` field, which should be added only to tools that are safe for programmatic or repeated execution.